The array form of server-side refusal fallback, in which a request lists its fallback models by name, restricts the choices for two Sonnet models. A `claude-sonnet-5-5` request may name only `claude-sonnet-5`. A `claude-sonnet-5-6` request may name only `claude-sonnet-5-5` and `claude-sonnet-5`. The feature is in beta and is documented for the Claude API and Claude Models on Google Cloud (Anthropic managed). This Anthropic C# SDK fragment fits a beta messages call to `claude-sonnet-5-5`:

```csharp
Fallbacks = new([new("claude-sonnet-5")]),
Betas = ["server-side-fallback-2026-07-01"],
```